When new Claude sessions stop starting across Slack channels that share a name pattern, open the matching rule from the **Channels** tab at `claude.ai/admin-settings/claude-tag` and look for a warning. It shows when the self-hosted environment those channels use has been deleted or restricted to some members of the organization. An Owner resolves it by switching to another environment or by choosing **Inherit**, which stops using the environment. The cause in Claude Tag is an unavailable environment on a channel rule.